**`create_sdk_mcp_server` as a replacement for a stdio server**

`create_sdk_mcp_server` in the Claude Agent SDK for Python builds an MCP server that runs inside the application's own process. It is the function to call when migrating from an external stdio MCP server, which runs as a separate process. Import your tool functions, pass them as `tools` together with a `name`, and put the returned server object in `mcp_servers` where the stdio dict used to be.

```python
from claude_agent_sdk import create_sdk_mcp_server, ClaudeAgentOptions
from my_tools import add, subtract  # Your tool functions

calculator = create_sdk_mcp_server(
    name="calculator",
    tools=[add, subtract]
)

options = ClaudeAgentOptions(
    mcp_servers={"calculator": calculator}
)
```